**Reducing the cost of a Claude app: two procedures**

A team that wants a Claude-powered app to cost less at equal or better quality has two procedures available. The choice depends on whether the team has an eval, meaning a repeatable test that scores the app's output quality.

With an eval, the team runs an eval-driven cost-reduction search. This work typically happens during a migration from an older model and prompt to a current one. The search cannot run without the eval, since its goal is defined in terms of measured quality.

Without an eval, the team follows a checklist in this order:

1. Caching
2. Input trim
3. Agent-loop hygiene
4. Output
5. Batch
6. Effort
7. Model

The two procedures place the model decision differently on purpose. In the eval-driven search, the model × effort walk comes early. That walk compares combinations of a model and an effort setting. An eval can detect that a stronger model at lower effort is the cheaper combination, so the team can explore models early and see the quality consequences. A team with no eval has no such measurement, which makes a model swap the riskiest change it can make and puts it at the end of the list.

Caching leads both procedures, in different roles. On the checklist it is the first item to work through. In the eval-driven search it is Step 0, a health check that precedes the cost levers. Those levers are worked in a fixed order, because moving a step later corrupts or wastes the steps in between.